Blog articles, ebooks, customer stories, webinars, and even events from Anthropic's partner ecosystem all appear in a weekly briefing that Anthropic sales reps receive on Mondays. That range of content was added gradually, through work with other teams across marketing to enrich the underlying data. The person who led that work, and who described it in August 2026, is field marketer Adam Ward, who built the briefing with Claude Code.